# How to pick up a Claude Code artifact after its link is gone

An artifact is a live web page that Claude Code publishes from a session to a URL on claude.ai. Artifacts are available on Pro, Max, Ultra, Team, and Enterprise plans. These steps cover the case where you ran `/clear` or started a new session and the link is no longer in your terminal.

1. **Run `/artifacts`.** Claude Code reads the list from your claude.ai account, so the command still works in a new session and after `/clear`. It shows the artifacts you own and the ones shared with you, and the current session's artifacts come first under **This session**.
2. **Check that you have the right page.** Select an entry and press `o` to open it in your browser, or `c` to copy its link.
3. **Attach it.** Press `Enter`. On an artifact that isn't attached to the current session, `Enter` attaches it. On one that is already attached, `Enter` opens it in the browser.
4. **Ask for the revision.** Claude publishes again to the same URL.

```text
Add a per-region breakdown below the summary chart and republish.
```

If you already have the link, you can skip the list. Giving Claude the URL is the other way to update an artifact from a session that didn't create it:

```text
Update https://claude.ai/code/artifact/5fbea6f3-... with today's numbers.
```

A long-running task can also republish as it makes progress, again at the same address. To browse outside the terminal, open the gallery at claude.ai/code/artifacts, which lists the artifacts you've created.